**Questions and answers: Zoom recording settings, analytics and registration scopes**

These answers follow the granular scopes reference shipped with the partner-built Zoom plugin in Anthropic's knowledge-work-plugins repository. A granular scope is the OAuth permission string listed for a particular Zoom API endpoint.

**Which scopes handle a meeting's recording settings?**
Reading them uses `cloud_recording:read:recording_settings`. Changing them uses `cloud_recording:update:recording_settings`.

**Does one scope cover all recording analytics?**
The reference gives two. The analytics details of a meeting or webinar recording map to `cloud_recording:read:recording_analytics_details`, and the analytics summary maps to `cloud_recording:read:recording_analytics_summary`.

**How is a recording registrant added, and how is the list retrieved?**
Creation is `cloud_recording:write:recording_registrant`, and listing is `cloud_recording:read:list_recording_registrants`.

**What changes a registrant's status?**
The scope is `cloud_recording:update:registrant_status`. Its action word is `update`, whereas creating a registrant uses `write`.

**What about registration questions?**
Get them with `cloud_recording:read:registration_questions` and edit them with `cloud_recording:update:registration_questions`.

**Do these scopes have suffixed versions?**
Yes. Every settings, analytics and registration scope named above is also listed with `:admin` and with `:master`.

**Is that true of every Cloud Recording endpoint?**
It is true of most. Scopes with the `cloud_recording` prefix usually come as a base scope plus those two variants. The two transcript endpoints have no `:master` form in the reference, and listing an account's recordings has no base form.